A museum kiosk displays a JSON fact card about each exhibit as the text arrives, with some details drawn from the web. The developer runs it on Claude Opus 4.8 and built the display from Anthropic's guidance on streaming schema-shaped responses, but the chunks are arriving smaller than expected.

The kiosk uses structured outputs, the Claude API feature that takes a JSON schema for the response. Anthropic's guidance on streaming structured outputs describes only models later than Claude 5.5. The same is true of the structured outputs note on citations with web search. Neither describes Claude Opus 4.8, Claude Mythos Preview, or any other model with a version number of 5.5 or lower.

On Claude Opus 4.8 and those other earlier models, structured outputs stream in smaller pieces than on later models. The developer should handle small pieces and not assume the citations note applies.